An Access bundle is the form that an organization's Claude Tag on-call takes. In this Team and Enterprise feature for incident response in Slack, the bundle carries the connections, repositories, and skills that Claude uses for incident work. Setup at `claude.ai/oncall` builds it, and it attaches to the Slack channels picked during setup. Routines scheduled in those channels, such as a morning incident digest, run alongside the bundle.